**Stream or poll for tracking a workflow run? Polling every two seconds is simpler for me to build.**

Use the session's event stream. In Claude Managed Agents (beta), each request your client makes to retrieve or list the session, its threads or their events counts toward the read limit for Managed Agents endpoints. A workflow run, the execution of an agent-written program that runs many agents, has a default lifetime of 24 hours, and a two-second loop spends 30 reads a minute for every resource it checks.

Listing events is still needed after a reconnect. A new stream connection delivers only events emitted after it opened, so list the session's events then to rebuild each run's state, and go back to following the stream.